A technical writer on macOS has a sandboxed script that should pop a preview page up in the browser, yet nothing opens. The commands `open` and `osascript`, along with URL-opening helpers, require Apple Events and Launch Services open requests. In Anthropic Sandbox Runtime (srt), the `allowAppleEvents` option re-enables them. It adds two sandbox rules:

```
(allow appleevent-send)
(allow lsopen)
```

It also permits mach-lookups for three services: `com.apple.coreservices.appleevents`, `com.apple.CoreServices.coreservicesd` and `com.apple.coreservices.quarantine-resolver`. With these allowed, his script can make its open request. The same permissions let any sandboxed command launch arbitrary applications, which run outside the sandbox entirely, so the option is meant only for commands that genuinely need to open URLs or applications.